**Generating an Excel workbook from Python through the Claude API**

To have Claude build a spreadsheet, a request needs three additions: a skill to load, the code execution tool, and the beta flags for code execution, the Files API and Skills. The skill is named in `container`, a parameter that exists only in the beta API. As of the October 14, 2025 Claude Cookbook Skills tutorial, that means calling `client.beta.messages.create` instead of `client.messages.create`, with the Anthropic-managed `xlsx` skill:

```python
from anthropic import Anthropic

client = Anthropic(api_key=API_KEY)
response = client.beta.messages.create(
    model="claude-sonnet-4-6",
    max_tokens=4096,
    container={"skills": [{"type": "anthropic", "skill_id": "xlsx", "version": "latest"}]},
    tools=[{"type": "code_execution_20250825", "name": "code_execution"}],
    messages=[{"role": "user", "content": "Create a quarterly sales report Excel file with revenue data and a chart"}],
    betas=["code-execution-2025-08-25", "files-api-2025-04-14", "skills-2025-10-02"],
)
```